After a model change in a fitness-coaching app, the on-call engineer sees calls that no longer get prioritized handling. Either the traffic used up the reserved tokens, or the new model is not covered at all, and the two causes need different fixes.

Response headers on the Claude API tell them apart. A Priority Tier commitment covers a specific model version. When a request uses `service_tier="auto"` with a model that has a commitment, the response includes `anthropic-priority-*` headers such as `anthropic-priority-input-tokens-remaining` and `anthropic-priority-output-tokens-limit`. Their presence shows that the request was eligible for Priority Tier, even if it was over the limit.

Headers on a request that was not assigned Priority Tier point to capacity; without them, the engineer should check the model and the `service_tier` value. Service tiers are legacy, and commitments are no longer sold.